`IZoomVideoSDKVirtualAudioMic` is a virtual audio microphone for injection in the Zoom Video SDK for Windows. The partner-built Zoom plugin's reference (anthropics/knowledge-work-plugins) lists it under "Virtual Devices" along with `IZoomVideoSDKVirtualAudioSpeaker`, a virtual audio speaker. The group also holds `IZoomVideoSDKVideoSource`, a video source for injection, and `IZoomVideoSDKShareSource`, a share source for injection. Two classes handle preprocessing: `IZoomVideoSDKVideoSourcePreProcessor` for video and `IZoomVideoSDKSharePreprocessor` for share.